The new memory experience is Claude's improved version of memory from chats. It is available on every plan: Free, Pro, Max, Ultra, Team, and Enterprise. A small number of users on those plans still have the older version, known as the legacy memory experience. Seeing Settings > Memory, or a "Generate memory from chats" setting in Settings > Your Claude in the updated Settings layout, indicates that an account has the new experience.